**Q: Field names for lead status, lead source and created date in each CRM, per Anthropic's Small Business plugin? And which statuses get dropped?**

The CRM field mapping in the plugin's `crm-of-record.md` lists them this way:

| Need | HubSpot | Salesforce | Zoho CRM |
|---|---|---|---|
| Lead status | `hs_lead_status` | `Status` | `Lead_Status` |
| Lead source | `hs_analytics_source` | `LeadSource` | `Lead_Source` |
| Creation date | `createdate` | `CreatedDate` | `Created_Time` |

The exclusions differ by system. In HubSpot, skills exclude leads marked `Unqualified`. In Zoho CRM, they exclude `Not Qualified` and `Junk Lead`. For Salesforce the mapping names no fixed value and says to exclude the org's own unqualified values.